A technical writer at a small software company wanted to volunteer for the Model Context Protocol (MCP) project but assumed that a group about infrastructure would only want people who write deployment scripts. She checked what the MCP Infrastructure Working Group, the group that builds and maintains MCP's shared infrastructure and automation, is chartered to produce. Its deliverables are three things: working infrastructure, automation repositories, and documentation for using and maintaining them. Written guides on how to use and look after the tooling therefore count as a deliverable alongside the running systems. The group tracks tasks in GitHub issues in the relevant repositories, and contributors can take on tasks based on their availability, so those issues were where she looked for a first task.